**I'm new to managing Claude Desktop 3P centrally. If the Enterprise Admin Console won't hold secrets, how do they reach the app, and where should things live on Windows?**

Secrets come from a helper script on the device. Install the script on every device, in a folder that only administrators can change. Then open the Enterprise Admin Console and enter the script's full path in the field that matches its purpose, such as **Helper script** for model request credentials or **Headers helper script** for a managed MCP server.

On Windows, pick a folder under `C:\Program Files` and include the drive letter in the path:

```
C:\Program Files\Corp\cred-helper.cmd
```